Members of a volunteer group building a disaster-supply tracker use different coding setups, and their AI assistants keep giving conflicting Claude API advice. The organizer wants everyone on the same reference material.

The `claude-api` skill provides that: an open-source Agent Skill with up-to-date documentation for the Claude API and its SDKs. It can be had in three ways.

1. Volunteers using Claude Code already have it. It ships bundled, with nothing to install.
2. Anyone whose environment supports Agent Skills can install it from the Anthropic skills repository:

```bash
npx skills add https://github.com/anthropics/skills --skill claude-api
```

3. It also installs as a Claude Code plugin from the `anthropics/skills` plugin marketplace.

Wherever it is installed, typing `/claude-api` invokes it manually.